**Q: Checklist, please. What do I change to turn on refusal retries in the Claude SDK?**

Two things. First, add the client-side fallback middleware to the SDK client, giving it the fallback models to try after a refusal. Second, send your requests through the beta Messages method. The middleware is in beta and handles calls to the SDK's beta Messages methods, which in Python means calls such as `client.beta.messages.create`:

```python
from anthropic import Anthropic, BetaRefusalFallbackMiddleware

# Step 1: middleware plus fallback models
client = Anthropic(
    middleware=[BetaRefusalFallbackMiddleware([{"model": "claude-opus-4-8"}])],
)

# Step 2: the beta Messages method
response = client.beta.messages.create(
    model="claude-opus-5-5",
    max_tokens=1024,
    messages=[{"role": "user", "content": "How do I prevent buffer overflows in C?"}],
)
```

Here a refusal from `claude-opus-5-5` leads to a retry on `claude-opus-4-8`.